# Worked example: linking a Google Cloud project for user profiles

A platform serves end customers with Claude Models on Google Cloud (Google managed) and attaches a user profile ID, the identifier for one end customer, to each request. It has two projects: one for customer traffic and one for internal use. Only the customer project sends profile IDs, so only that one gets linked. Its link goes to the Anthropic organization that creates the user profiles.

Before starting, the team notes one effect specific to this platform. A linked project can give zero data retention (ZDR) to every end customer in it after the company accepts ZDR terms.

1. Priya, an owner of the organization that creates the profiles, logs in to Anthropic's Verification Portal at `portal.anthropic.com`. She opens **Linked accounts** and begins linking the project. An admin could have done the same.
2. The portal provides instructions. Marco carries them out, because he can manage IAM in the Google Cloud project.
3. Priya returns to the portal, since the verification is finished by whoever began the link. In her case the portal asks about the project's purpose. It serves end customers, so she picks **Customer use**. She checks the answer before submitting, as a later change might need Anthropic support.
4. The portal lists the project as **Linked**, which marks the process as complete.

Had the profile-creating organization been on Claude Platform on AWS, step 1 would differ. Priya would sign in to the Claude Console from AWS with the **Admin** role, go to the Grants or Programs page, and click **Open Verification Portal**.